# Identity and access on Claude Platform on AWS

Most questions about who may do what on Claude Platform on AWS are answered in AWS. Anthropic operates the platform, and AWS provides the authentication layer and access control through IAM. Several behaviors follow that pattern, and one session rule sits alongside them.

## API callers

A request authenticates with SigV4, the AWS request-signing scheme, or with an API key. OAuth authentication is not supported. Signing in with Claude, a beta feature, is unavailable too, and a developer who wants to support it creates the app in an organization on the first-party Claude API.

## People

Parts of the Admin API are missing on Claude Platform on AWS. Organization membership is handled in AWS IAM instead. Users also cannot be added to or removed from an individual workspace. Access comes from IAM policies written against the workspace's ARN, which has this format:

```text
arn:aws:aws-external-anthropic:{region}:{account-id}:workspace/{workspace-id}
```

## Self-hosted workers

In Claude Managed Agents, a worker on a self-hosted environment proves its identity with AWS IAM (SigV4) or with an API key generated in the AWS Console. It does not use an environment key. One generated in the Claude Console fails against the Claude Platform on AWS endpoint.

## Long-running sessions

A Claude Managed Agents session on Claude Platform on AWS may work on its own, receiving no user events, for as long as 6 hours. Past that point it must be reauthenticated before it continues. The procedure is short: send the session any user-role event. This limit is one of the ways in which sessions on Claude Platform on AWS differ from first-party Claude Managed Agents.